**If I hit Allow once when Claude wants to edit my Google Calendar, am I giving it permission from now on?**

No. **Allow once** approves just the change that Claude is asking about, and Claude asks again next time. Read the request before you select it so that you know which change you're approving.

Longer-lasting permission comes from different options. Setting a tool to **Always allow** in the Google Calendar connector's **Tool permissions** lets Claude use it without asking until you select **Needs approval** again. Selecting **Allow for all scheduled runs** lets later runs of a scheduled task use that tool without asking.